A Models API query returns live capability data about Claude models, which a static table cannot offer. Printed tables of Claude models are cached snapshots. The Models API, the Claude API's metadata interface, reports a model's context window, its maximum output tokens and its support for features such as thinking, vision, effort and structured outputs. Whenever an answer about any of these has to be live, the query takes priority over the table.